Async tools are an exception to the advice to default to the SDK tool runner (beta) on the Claude API. An async tool call is a slow one that your code answers right away with `status: "running"`. The runner doesn't support them, so you write a manual loop. That loop also has a different exit rule from an ordinary one: a `stop_reason` of `end_turn` does not end it while a call is still running. It stays alive so that it can send that call's result.